Each smart report in Claude Enterprise, an analysis of how a team uses Claude, has one consolidated list of recommendations. The list includes recurring workflows to turn into skills and rules to add to the organization's code repository. Any finding in the report can be shared as an artifact with the people who can act on it. Anthropic described these capabilities on October 28, 2026.